# Self-test: installing the right release for Claude API version 2026-10-21

Each question concerns the first Anthropic SDK or CLI release that uses Claude API version `2026-10-21`, the target of an upgrade from `2023-06-01`.

**1. A Python developer and a Ruby developer both write down "anthropic 2.0.0". Who is right?**
Both are. Version 2.0.0 is the first release on `2026-10-21` for the Python `anthropic` package and for the Ruby `anthropic` gem.

**2. A PHP developer runs `composer update`. Is that sufficient to reach `anthropic-ai/sdk` 1.0.0?**
No. On its own, that command keeps to the project's existing version constraint. The upgrade to 1.0.0 comes from `composer require "anthropic-ai/sdk"`.

**3. A TypeScript project raises `@anthropic-ai/sdk` to 1.0.0 and leaves `@anthropic-ai/vertex-sdk` on a pre-v1 release. What gets installed?**
Two copies of `@anthropic-ai/sdk`. The older Vertex package needs a version below 1, so the package manager adds an older copy for it. Moving it to v1, which needs v1 of `@anthropic-ai/sdk`, in the same upgrade avoids this. The rule also covers `@anthropic-ai/bedrock-sdk`, `@anthropic-ai/foundry-sdk`, `@anthropic-ai/aws-sdk` and `@anthropic-ai/google-cloud-sdk`.

**4. Which edits does Go SDK 2.0.0 require in import statements?**
Its module path is `github.com/anthropics/anthropic-sdk-go/v2`. Imports of `github.com/anthropics/anthropic-sdk-go` and of its packages, `github.com/anthropics/anthropic-sdk-go/option` among them, must be rewritten to begin with that path. The final action is `go get github.com/anthropics/anthropic-sdk-go/v2`.

**5. Someone installed the `ant` command-line tool with Homebrew. Is a new command needed?**
No. The release to install is `ant` 2.0.0, and both the Homebrew command and the release downloads are unchanged. Installing with `go install` is the case that differs, because `/v2` joins the path.